`ant beta:sessions connect <session-id>` attaches a terminal to an existing Claude Managed Agents session. This command of Anthropic's `ant` CLI loads the session's transcript and then follows it live. While attached, the user can step in by sending a message, interrupting the agent, or allowing or denying a tool call that is waiting for approval.

```sh
ant beta:sessions connect sesn_011CZkZAtmR3yMPDzynEDxu7
```